**One file after five rounds, not five files**

Five finished rounds of a hillclimb (the `claude-api` skill's round-by-round process of trying changes against an eval set) should still leave just one custom page on disk. Each time a step or round ends, the build script overwrites the same `.html` file. Anything lengthy on it is folded away until the reader expands it. Should the page show a round whose cases are still being run, that round carries a progress label in the form `N/M cases`.